A Claude Managed Agents environment key lets its holder read every session in that environment and post tool results to it. In the Kubernetes namespace that runs the sandboxes, several rights can each hand the key over: reading or changing Secrets, creating pods or any object that makes them, changing a running pod, and running a command in the dispatcher's pod or adding a debug container to it. Changing the Secret matters because its `ANTHROPIC_BASE_URL` decides where the dispatcher sends the key. Grant these rights to as few people and service accounts as you can.